A test engineer reviewing Anthropic's Terraform provider asks where the compatibility check gets its many sample configurations and what makes them realistic enough to be accepted.

They come from the search step of `tfcompat`, the tool in anthropics/terraform-provider-anthropic that compares a provider built from checkout OLD with one built from checkout NEW. The tool proposes configurations from OLD's schema and keeps those that OLD accepts. It continues until every path is set in one configuration and every optional path is absent from one.

Values come from three places:

- attribute descriptions: quoted literals, numbers, `Available values`, and file paths
- OLD's error messages
- edge-case probes

A path that the tool could not test is reported as a finding of kind `uncovered`. Provider settings that are valid only together come from `seeds.json`.